Fatima mentors junior developers and wants every change read by a colleague, because that is how her team learns. Claude's feedback is welcome, but she doesn't want it to count as a sign-off.

Claude Approvals, a check on GitHub pull requests that reports who still has to approve, covers this with the starter policy "Keep two people on each change":

```yaml
# .claude/approvals.yml
version: 1
mode: observe
rules:
  - purpose: "A change takes two people."
    paths: ["**"]
    verdict: { claude: comments, seats: 2 }
    advisory: [claude/code_review]
  - purpose: "A change in a .claude folder takes two people."
    paths: ["**/.claude/**"]
    nested: inherit
    verdict: { claude: comments, seats: 2 }
```

The policy asks for two people on each change. Once Fatima enforces it, a pull request usually needs one person besides the author, and Claude only comments. The first rule lists `claude/code_review` under `advisory`, so pull requests can get a billed Code Review. The file starts in observe mode, which shows what the policy would decide.